**Unscanned skills in a Code session**

A Code session in Claude Desktop on third-party (3P) can pick up skills from `.claude/skills` folders on the user's device, where Claude Code skills are kept. Since those skills were never saved through the app, no scan examines them. Administrators who rely on skill scanning should know that it excludes these folders, along with any other skill that exists outside the app's own saved skills.